A streamed thinking summary on Claude Platform is a condensed account of the reasoning Claude does before it answers, delivered to an application in a stream. The application can display the summary as it arrives, ahead of the answer. Written by a different model from Claude's full thinking, the summary preserves the key ideas. The alternative is the `display` value `"omitted"`, with which the Claude API sends no thinking text ahead of a streamed answer.